A veterinary-clinic software vendor keeps a spreadsheet of the access events that Anthropic reports, and once a quarter someone compares old rows by eye to see whether any vanished or changed.

Claude Platform has a cryptographic replacement for that chore. Organizations with Access Transparency, which is available to eligible customers, get a transparency log. The Compliance API serves its signed checkpoints (short statements that commit to every entry so far) and its Merkle proofs. Together they let the vendor verify that no Access Transparency event was removed or altered after it was committed to the log.

Two cautions apply. The log is in beta, so endpoints and response shapes can change. It is also provided for information only: it is not designed or certified to satisfy any security, privacy or regulatory requirement, and the vendor must decide whether it fits the vendor's own obligations.